`claude-sonnet-5-6` is the Claude API ID of Claude Sonnet 5.6. Its siblings follow the same pattern: `claude-fable-5-2` for Claude Fable 5.2, `claude-opus-5-6` for Claude Opus 5.6 and `claude-haiku-5-5` for Claude Haiku 5.5. These strings are also the model IDs on Microsoft Foundry, on Claude Platform on AWS, and on Claude Models on Google Cloud in both its Google managed and Anthropic managed forms.